Keeping emergency data current in Zoom Phone means adding, listing, updating and deleting emergency addresses, batch adding emergency service locations and updating them. Related APIs list nomadic emergency services users, tracked locations, and the real-time location of IP phones. The classic Zoom OAuth scope associated with these operations, and described as viewing and managing all sub accounts' Zoom Phone information, is `phone:master`, per the partner-built Zoom plugin for Claude in anthropics/knowledge-work-plugins.